`betafallback.BetaRefusalFallbackMiddleware`, from `lib/betafallback` in the Anthropic Go SDK, is the client-side refusal fallback middleware. It serves Claude Fable 5.2 code on platforms other than the Claude API and Claude Models on Google Cloud (Anthropic managed), the only two where server-side fallbacks are documented. Registration goes through `option.WithMiddleware`, and `betafallback.WithBetaFallbackState` supplies per-conversation state. The `...` below stands for the middleware's arguments.

```go
option.WithMiddleware(betafallback.BetaRefusalFallbackMiddleware(...))

betafallback.WithBetaFallbackState(&betafallback.BetaFallbackState{})
```